**`rendererType` and `type` in Zoom Probe SDK video options**

`rendererType` is the video options key that the Zoom Probe SDK reference and the `zoom/probesdk-web` sample prefer, whereas some of the SDK's docs use the key `type`.

```text
Some docs:             type
Reference and sample:  rendererType
```

The Probe SDK validation notes in the partner-built Zoom plugin for Claude (GitHub repository anthropics/knowledge-work-plugins) label this mismatch doc snippet drift. Their recommendation is to normalize renderer options through a shared utility in the app.